Comprehensive credit analysis depends on data and research, and an AI application or an analytics workflow needs that material supplied to it. On the Claude marketplace, the listing that claims to fill this role, providing what it calls "GenAI-ready data and research" to both AI applications and analytics workflows, is Moody's Credit MCP. The wording is the listing's own description of the product.